**Safety Case and Transcript storage** can refuse an Enterprise Frontier Safeguards (beta) bucket on Amazon S3 even when its roles don't have fixed names such as `anthropic-efs-ingest`. In that case, fix what the failed checks list and save the workspace again. Contact your Anthropic account team if the message says the bucket can't store Cases and transcripts, or that storage can't be attached for transcripts yet.